Voice interactions for phone-based sales, predictive customer insights and agentic workflows spanning customer-facing and internal operations were all under exploration at Vambe when the Claude Platform case study on the company was written. Geographically, the Chilean startup's nearest priority was the largest market in Latin America, Brazil.